**Missing toggle in `/config` and no next-prompt suggestions**

If an interactive Claude Code session never proposes a next prompt and `/config` has no switch for the feature, consider whether the session has its feature flags. Sessions that don't fetch them, such as those running on a third-party provider or routed through a Claude apps gateway, behave this way by default. So does the first session after installing or upgrading Claude Code, while its flags are still missing. The hidden toggle is called **Prompt suggestions**, and the feature it controls is off by default under these conditions.